A privileged header does not protect a legal answer once it is pasted somewhere that waives privilege. Anthropic's product-legal plugin names those places as public channels, company-wide lists, vendors, the counterparty or opposing counsel, and clients in the case of work product. To avoid silently adding the header and then helping send the text there, Claude is told to check any named destination first, flag one that seems outside the privilege circle, and offer three options: a legal-only privileged version, a sanitized one for the wider audience, or both. This is the destination check of the `is-this-a-problem` skill in anthropics/claude-for-legal.